The developability reference of the Binder Gauntlet skill (anthropics/life-sciences) links a binder's format to a half-life class. It gives three classes. A bare binder under 30–50 kDa is subject to renal filtration and lasts minutes to hours. An albumin-binding format lasts days. An Fc format lasts days to weeks. These classes follow from the format in which the protein is used, not from its amino acid sequence.